After relocating abroad for work, an architect named Hanna kept the card from her former home country but typed in her new address when paying for Claude. The payment was declined.

Two location rules apply to payments to Anthropic. First, the payment method's billing address and its origin country must both be eligible according to Anthropic's list of supported billing locations. Second, the billing address must match the payment method's origin country. Hanna's combination of a card from one country and an address in another does not meet the second rule.

She should review the list of supported billing locations and confirm that both her card's origin country and its billing address are eligible. She then needs to pay with a credit or debit card whose billing address is in the card's origin country. That address should also match what her bank has on file.